Dealers using a car-listing description tool report that the "regenerate" button does nothing. The dashboard looks healthy, but the server log shows this:

```
403 user_profile_not_billable
```

The tool uses Linked billing, part of the Claude Platform OAuth Beta Service, and the team recently turned on `disable_operator_only_auth`. With that setting on, only a customer's own access token can bill them. The "regenerate" code path still calls Claude as the operator service account alone and sets `bill_to: "user_profile"` for a linked dealer, which is exactly the request that gets this error.

The dealer's status gives no hint, because the customer still shows as **Linked**. The operator has to watch its logs for the error. Sending the request with the dealer's access token fixes it, and turning the setting off restores the default.